**400 `invalid_request_error` for Managed Agents web tool settings**

A 400 `invalid_request_error` is how Claude Managed Agents (beta header `managed-agents-2026-04-01`) rejects `web_search` or `web_fetch` settings that break a format rule or limit. Validation runs when you create or update an agent, and when you create or update a session that supplies `tools`. For a malformed domain, the message gives the list's name and the domain's zero-based position:

```text
allowed_domains.0: IP addresses are not supported; provide a plain hostname like "example.com"
```